A 404 from the Claude Compliance API whose message names a resource or a resource type means that the ID in the path does not exist or was already deleted. Compliance API deletes are permanent, so for a previously known ID the content is usually gone, removed by a delete call or a retention policy. For a file or artifact, a user might instead have deleted its chat in claude.ai.